**Plain strings replace single-case enums in PHP**

To check for an agent message in beta Managed Agents with the Claude PHP SDK on API version `2026-10-21`, test against the literal string, since `Type::AGENT_MESSAGE->value` refers to a deleted enum:

```php
$event->type === 'agent.message';
```

Setting such a type follows the same rule, and a string is the only thing `withType()` accepts. When adding a session resource, `'file'` is the default type, so you may omit the argument, or pass it as a string, in `$client->beta->sessions->resources->add()`.